**Decision guide: options of the merchant agent's Messages API runtime**

The following choices apply to `MerchantAgent`, the class in `merchant_agent_runtime` that runs the merchant agent's turns in Anthropic's `commerce-agents` repository.

**If conversations grow long with tool results,** set `clear_tool_results_above_tokens`. Every turn-loop call then also asks the API to clear old tool results from its copy of the conversation, which is server-side context editing. Your stored `messages` list does not change. The analysis delegate keeps a short conversation that never carries this request.

**If the agent should have `run_analysis`,** set `enable_analysis`, and `analysis.py` builds the delegate behind it. Two limits apply: `analysis_timeout_s` stops a run, and `max_delegate_calls_per_turn` is the number of runs the executor allows in a turn.

**If you are deciding how the model thinks,** the relevant names are `thinking_mode` and `thinking_effort`. Every call sends thinking in that mode at that effort, so the values reach the analysis delegate's calls as well as the turn loop's.

**If you are checking how caching works,** look at `rolling_conversation_cache`. Each model call carries a cache breakpoint on the newest persisted message, and the breakpoint exists on the outgoing request only.

**If the deployment has presentation tools or delegates of its own,** use `extra_presentation_tools` and `extra_delegates`, which append a deployment's extensions.

**If the portal has its own memory routes,** have them read and delete through `agent.memory.store`. The attribute `agent.memory` is the agent's `MemoryRuntime`.